**Expecting to find the head office's account**

A cinema chain's head office has used Claude for a year under negotiated pricing. Now a developer building a showtime chatbot wants to connect through the chain's Google Cloud project, and she assumes that she will land in the familiar account with the familiar rate.

She should pause before subscribing, for two reasons. Setting up Claude Models on Google Cloud (Anthropic managed) creates a new Anthropic organization for the Google Cloud project. It stands apart from every Anthropic organization the company already has, and a Claude Enterprise organization is no exception.

The second reason is timing. A discount can't be applied to usage that has already happened. Since the chain has an existing discount, someone should contact its Anthropic or Google Cloud account representative first, and the setup steps should begin only after that conversation.